**The Android bridge's event emitter list (Zoom Meeting SDK React Native wrapper)**

The Android bridge is the native Android side of the Zoom Meeting SDK React Native wrapper. It exposes lifecycle hooks, but its event emitter list, which names the events that the bridge emits, is currently empty. That is how the Zoom plugin describes it in its native bridge notes. The plugin is a partner-built Claude plugin for Zoom integrations, published in the anthropics/knowledge-work-plugins GitHub repository, and its word "currently" marks this as the bridge's present state.